A WhatsApp or email campaign prepared through Claude in the Supersei sales CRM starts out as a draft, and it can be launched only once the exact count has been confirmed. Marketing users are also able to preview the audience. This preview, draft and confirm process is part of the Supersei CRM connector listed in the Claude marketplace.